A project-management tool wants Claude to reach the team's issue tracker through a remote tool server, and to clear out old tool results as conversations grow. The Java developer searches `com.anthropic.models.messages` for suitable classes and finds none.

Both needs are beta features of the Claude API: the MCP connector, which attaches an MCP server to a request, and context editing. The Anthropic Java SDK keeps beta-endpoint types in `com.anthropic.models.beta.messages`:

```java
import com.anthropic.models.beta.messages.MessageCreateParams;
import com.anthropic.models.beta.messages.BetaMessage;
import com.anthropic.models.beta.messages.BetaStopReason;
import com.anthropic.models.beta.messages.BetaContextManagementConfig;
import com.anthropic.models.beta.messages.BetaMcpToolset;
import com.anthropic.models.beta.messages.BetaRequestMcpServerUrlDefinition;
```

The last two serve the MCP connector, and `BetaContextManagementConfig` serves context editing. One class in the list carries no `Beta` prefix: this package has its own `MessageCreateParams`. All of these types are used with `client.beta().messages()`.